**Smallest possible request to read a claude.ai conversation through the Compliance API?**

*List chats gave me names and dates but no text. What comes next, and how many calls does it take?*

One call is enough. List chats returns metadata only, so pass the chat ID to Get chat messages (`GET /v1/compliance/apps/chats/{chat_id}/messages`). It returns the chat's metadata together with a `chat_messages` array sorted by `created_at`. If you leave `limit` off, the full message set arrives in a single response.

```bash
curl --fail-with-body -sS \
  "https://api.anthropic.com/v1/compliance/apps/chats/claude_chat_01H5CWunD7RpVJ5bHa8RCkja/messages" \
  -H "x-api-key: $ANTHROPIC_COMPLIANCE_ACCESS_KEY" \
  -H "anthropic-version: 2026-10-21"
```

The endpoint is available only to Claude Enterprise organizations and needs a Compliance Access Key with the `read:compliance_user_data` scope. An Admin API key gets 403 Forbidden.